**Once MAIA is connected to Claude, what can I control from there while it works?**

The MAIA connector for Claude lets you begin, steer and inspect work in MAIA, a geospatial research engine that builds each answer as a project with a map and a table. You can start a project for a county and send follow-up requests afterward. During a run, while MAIA's agent is working, you can answer the questions MAIA asks and approve larger steps. The connector also lets you check progress and review the layers and views in your projects. Its tool list includes names such as `create_project`, `find_county`, `send_message`, `respond`, `approve_step` and `get_run`.